**Q: If I add an entry to the use case registry, my old impact assessments update automatically, don't they?**

They don't. According to the `/ai-governance-legal:customize` skill, part of the AI Governance plugin in Anthropic's claude-for-legal repository, a new entry in the use case registry (the list of approved, conditional and never use cases) is matched by `/use-case-triage` on its next run. AI impact assessments (AIAs) that already exist stay as written. The skill's example explanation puts it this way: "Existing AIAs aren't rewritten — re-run them if you want the new posture reflected." To bring an earlier assessment in line with the change, run it again.